Errors about the thinking types `"disabled"` and `"between_tools"` on the Claude API come back as 400 responses of type `invalid_request_error`. Two phrases in their messages have a specific meaning. "Thinking is disabled" applies to `"between_tools"` as well as `"disabled"`. "Enable thinking" refers to adaptive thinking, which you get by leaving out the `thinking` parameter or by sending this value for it:

```json
{"type": "adaptive"}
```